**"New to the organization" and "Automating their own work"**

Two of the sections included in each smart report are "New to the organization" and "Automating their own work." The first shows work that was new to your organization. The second shows work that people have automated for themselves. Smart reports analyze how a team uses Claude, are available on Claude Enterprise plans, and are off by default until turned on in the organization's settings.